A frontend developer named Hugo suspects some of his UI components have no tests. His workaround is to open the components folder and compare files against test files one at a time, and he is not confident he catches everything.

In Claude Code, an @-mention (typing `@` followed by a path in the prompt) works on a directory. Hugo can point Claude Code at the entire folder and ask his question once:

```
@src/components/ which components are missing tests?
```

Asking this way can surface components that were overlooked; in an example post from the Claude Code champion kit, the same approach turned up two that the engineer had missed. The path after `@` should be the directory Hugo wants examined, so he swaps in his own folder if his project is laid out differently.